Following a running Kobiton test run means checking on it repeatedly until all of its executions have reached a terminal state. The Testing plugin in the Claude marketplace, which connects Claude to the Kobiton mobile testing platform, has a skill that does this polling and narrates the run to the user. That skill reads the org's live-remediation flag up front and also surfaces the live-remediation URL. Its name is monitor-test-run.